Tempted to fire a few hundred test calls right away, an engineer on a subtitle-cleanup tool pauses to ask whether there is a cheaper way to learn what one cleaned episode costs on the Claude API.

The cost-optimization workflow takes whichever honest number is cheapest to obtain, in this order:

1. History, which is free. Usage and cost reports supply dollars and the developer or the logs supply the task count, or logged `usage` objects are rolled up per task.
2. A baseline run, which is paid. It runs the project's eval or, with no eval, replays a representative sample of real requests, after the expected cost is stated and approved.

If the spend is declined, the work continues with an estimate built from the code plus any bill figure read off the Console. That number is labeled as an estimate in the report.